On his first week at a small software agency, a junior engineer sees long permission strings in a Zoom app's configuration and asks how to read them. The granular OAuth scopes reference in the Zoom plugin, a partner-built Claude plugin in Anthropic's knowledge-work-plugins repository, shows a consistent pattern across its Zoom Meeting tables. A scope name is a series of parts joined by colons: a prefix, an action, and a resource, sometimes followed by an `:admin` or `:master` suffix. The action is one of `read`, `write`, `update` or `delete`. Creating a meeting is listed with three forms:

```
meeting:write:meeting
meeting:write:meeting:admin
meeting:write:meeting:master
```

Here the first `meeting` is the prefix, `write` is the action, and the second `meeting` is the resource. The first line has no suffix, since the suffix is optional.